**I've never called the Claude API before. Should I jump straight into the Claude Cookbooks, or is there something to do first?**

Start with a course first. The README of the Claude Cookbooks (anthropics/claude-cookbooks on GitHub) recommends that developers who are new to working with the Claude API begin with the Claude API Fundamentals course, which is meant to give a solid foundation. That course lives in a different GitHub repository, anthropics/courses, inside the folder named `anthropic_api_fundamentals`. Once you have worked through it, the cookbook examples are the natural place to look for code you can adapt.